**Where `/goal` works**

`/goal` is the Claude Code command that sets a completion condition, so that Claude keeps taking turns until a model judges the condition met or impossible, or an error you have to fix clears it. The command isn't limited to an interactive terminal session. It also works in non-interactive mode (a run started with `claude -p`), in the desktop app, and through Remote Control.